All that a greeting card shop needs is to send a customer's occasion and tone to Claude and get a verse back. Looking at the list of Claude API endpoints for batches, files, skills, and sessions, the shop's developer is unsure which one handles a plain exchange with the model.

The Messages API is the fit. It is the part of the Claude API used for direct model interactions: code sends messages to Claude for conversational interactions with `POST /v1/messages` at `https://api.anthropic.com`. Managed agent infrastructure is a separate offering, Claude Managed Agents, and a single verse does not call for it.

For the exact request details, the developer should open the Messages API reference at `https://platform.claude.com/docs/en/api/messages/create`, which gives the complete API specification for direct model interactions.